In-house IP counsel at a toy maker hurried through onboarding between meetings and is unsure whether he ever said who signs off on enforcement letters. He does not want a configuration with holes he never noticed. The ip-legal plugin in Anthropic's claude-for-legal repository guards against that in its cold-start-interview skill. Before writing the practice profile, Claude is told to review the interview and list every question that was skipped or answered with a placeholder, paying particular attention to the enforcement posture, the approval matrix and the portfolio list. It then says: "Before I write your practice profile, here's what's still open: [list]. Want to fill any of these now, or leave them as placeholders?" and waits. The skill forbids silent gaps: each placeholder should reflect the user's deliberate choice to skip, not a question that scrolled past.